An administrator maintains an internal wiki with links to Model Context Protocol (MCP) extension specifications on GitHub. Several links now lead nowhere, although the repositories and package names look the same as before.

This is a known cost of SEP-3392 (Extension Lifecycle, Final, created 2026-09-25). It shows an extension's maturity stage in a directory (`specification/experimental/`, `specification/beta/`, `specification/stable/`) and not in the repository name. One repository can then hold work at several stages, and no rename breaks package names or module paths when a stage changes.

GitHub does not redirect a moved path, so links to old paths on the default branch break. She has two durable options. A link to a tag or commit does not break and suits citing exact text. The extensions page on the MCP website is the stable entry point for general reference.